**Three situations that call for resuming by ID**

An agent has finished analyzing code and should now act on its findings without reading the same files again. A run was cut short by a turn or budget limit and needs to keep going under a higher one. A process was restarted, and the session ID saved before shutdown is at hand. In the Claude Agent SDK, for both Python and TypeScript, each of these is handled by passing the session ID to the `resume` option of `query()`.